Each week a script at a film-production company walks its bucket to see which key encrypted the transcript and review files from a Claude-based script-breakdown tool. Its author would like to know whether the access policy settles this at write time.

It does. In the Enterprise Frontier Safeguards (EFS) template for a customer-held Amazon S3 bucket, every `s3:PutObject` granted to the transcripts role or the review role includes these two conditions:

```yaml
StringEquals:
  s3:x-amz-server-side-encryption: aws:kms
  s3:x-amz-server-side-encryption-aws-kms-key-id: {"Fn::GetAtt": [RetentionKey, Arn]}
```

A write must request SSE-KMS and name `RetentionKey`, the stack's KMS key, by its full ARN; otherwise these grants do not allow it. The rule spans transcripts, the setup probes under `transcripts/test-setup/*`, review cases, review summaries and review notices, so all five are encrypted under that key. The ARN to compare against appears in the stack's `KeyArn` output.